**Couldn't I inspect the thinking blocks, confirm the sensitive string isn't in them, and let `"drop_block"` handle the rest?**

Neither half of that plan holds up. On Claude models with preserved thinking, such as Claude Opus 5.6, you can't read or edit what's inside a `thinking` or `redacted_thinking` block, and any block produced after a secret, personal data or injected text appeared can repeat it.

`"drop_block"` is an option for turns whose thinking a cut has invalidated, but it leaves the blocks sitting in your stored history, so the text may still be there. Purging means deleting those blocks yourself: every one after the first place the text appeared, or all of them if it was in `system` or `tools`. The conversation then carries on without that reasoning.